Anthropic's guide "Zero Trust for AI agents" defines the first two tiers of output filtering as follows. Foundation, the minimum viable level, scans outputs for patterns matching personally identifiable information (PII), credentials and sensitive business data, blocks or redacts what it detects, and logs filtering events. Enterprise, the next level, is semantic analysis of outputs before delivery: it analyzes meaning rather than just matching patterns, detects attempts to encode sensitive data, and identifies outputs that might enable social engineering.